**Worried about multi-request turns: if `response_inclusion` is `"excluded"` and code execution pauses halfway, will I be missing blocks I have to send back?**

No, the Claude API covers that case. On the web fetch tool (`web_fetch_20260318` or later), `"response_inclusion": "excluded"` removes only results that a completed code execution call in the same response consumed. Two kinds of results always come back in full, whatever the setting:

- results from direct web fetch calls
- results from code execution calls that paused before completing

They are returned so that you can send them back in your next request. Write your handling code to expect full `web_fetch_tool_result` blocks in some responses even with exclusion turned on.